To find the one Claude model that it uses, a veterinary clinic's appointment assistant currently loops over the whole model catalogue and compares names until it hits a match. The developer already knows the identifier, `claude-opus-5-6`, and the loop feels like a detour.

Anthropic's C# SDK has a direct lookup in its Models API. `client.Models.Retrieve` takes a model ID as a string and returns that single model:

```csharp
var one = await client.Models.Retrieve("claude-opus-5-6");
```

The call is asynchronous, so it is awaited, and `client` is the application's `AnthropicClient`. The two Models API methods divide the work by what the caller knows. `client.Models.List()` suits code that has to discover which models are available, while `Retrieve` suits code that holds an ID and wants only that entry. The clinic's loop shrinks to one line.